# How to add and remove extensions with care in Claude Code 2.1.327

Claude Code, Anthropic's agentic coding tool for the terminal, can be extended with MCP servers and with plugins that come from marketplaces. Version 2.1.327 changed several steps of managing them.

**1. Pass a server's JSON through standard input.** A trailing `-` makes `claude mcp add-json` read the server's JSON from stdin, so any tokens in it can stay off the command line:

```bash
claude mcp add-json <name> - < server.json
```

Run this from your own shell. The stdin form is not available inside a Claude Code session.

**2. Check the project file if a project-scoped add stops.** The command `claude mcp add --scope project` now halts when `.mcp.json` lists its servers at the top level and has no `mcpServers` key. It stops instead of overwriting the file.

**3. Read the question before removing a marketplace.** In `/plugin`, the prompt that precedes a marketplace's removal now states that the settings and saved data of that marketplace's plugins are deleted.

**4. Look for broken pieces in `/status`.** The command now lists broken agent, skill, command and output style files. The same list reports keybinding errors, an unavailable sandbox, permission settings that are being ignored, and hook matchers that never match.

**5. Confirm which value is in force.** If a row in `/config` is overridden by other settings, version 2.1.327 shows a note saying so.